**Need the in/out list for the Claude Enterprise audit scope. Which parts are beta?**

An Enterprise Admin API key holding `read:org_audit` can call five groups of endpoints, two of them in beta.

| Endpoints | Beta |
|---|---|
| All read endpoints of Admin API user management | |
| All read endpoints of the Compliance API | |
| All Plugins API `GET` endpoints | |
| All Connectors API `GET` endpoints | Yes |
| The IP allowlist read endpoint | Yes |

Every other API that Enterprise Admin API key scopes apply to is out. That includes the Spend Limits API and the analytics APIs, which have their own read scopes, `read:spend_limits` and `read:analytics`. The audit scope is read-only throughout.